**The `Dockerfile` in the Claude Gateway GCP example builds the image that runs the `claude gateway` binary, right?**

Yes. In the `examples/gateway/gcp` directory of the anthropics/claude-code repository, which holds reference artifacts for running Claude Gateway on Google Cloud, the `Dockerfile` defines the runtime image for the `claude gateway` binary. Other jobs go to neighboring files: `gateway.yaml.example` is the gateway config template, `setup.sh` scripts the deployment walkthrough via `gcloud`, and `terraform/` provisions the full architecture. Like those files, the `Dockerfile` is part of a working example that Anthropic expects you to adapt, and it is not a supported production deployment.